**Recognizing a workload authorization grant after decoding it**

Decode the `assertion` parameter of a token request that Anthropic sends for a Claude Managed Agents agent, and the first part of the JWT reads:

```json
{"alg": "ES256", "typ": "oauth-wag+jwt", "kid": "key-..."}
```

From these values an authorization server learns the signing algorithm, the token type it has to check for, and which of the issuer's keys to verify against. Never accept `none` or an HMAC algorithm in place of the key's algorithm. This object is the header of a workload authorization grant, which is in beta and must be requested.